For excessive delegation by models such as Claude Opus 4.6, Anthropic supplies a sample prompt for subagent usage. It gives Claude explicit guidance on when a subagent, a specialized agent that receives delegated work, is warranted and when Claude should do the work itself:

```text
Use subagents when tasks can run in parallel, require isolated context, or involve
independent workstreams that don't need to share state. For simple tasks, sequential
operations, single-file edits, or tasks where you need to maintain context across steps,
work directly rather than delegating.
```

Add guidance like this when you observe overuse.